A chief of staff prepares the weekly executive briefing and spends hours digging for goals, open requests and past changes. He wants to know how many kinds of information Claude could search in the company's portfolio system. The Dragonboat plugin in the Claude marketplace exposes nine search tools:

```
search_capabilities
search_customer_requests
search_metadata
search_objectives
search_portfolio_history
search_portfolio_items
search_solution_requests
search_timeframes
search_user_views
```

The names point to capabilities, customer requests, metadata, objectives, portfolio history, portfolio items, solution requests, timeframes and user views. Search is the largest group of tools on the plugin's page. The listing's search example is "Show me all initiatives that are at risk," which returns at-risk items with owners and health status. A Dragonboat account with MCP enabled is required.